**Is `managed-agents-2026-04-01` automatic everywhere?**

*In the SDK I never think about the Managed Agents beta on session calls, so I figure the `ant` CLI and cURL behave alike. We use files on a self-hosted Claude Managed Agents server.*

The clients differ. SDK session calls add the Managed Agents beta for you, and you pass the files beta, `self-hosted-files-2026-12-09`, with each call.

With the `ant` CLI, you pass `self-hosted-files-2026-12-09` with `--beta`, and session commands also need `--beta managed-agents-2026-04-01`. With cURL, `self-hosted-files-2026-12-09` goes in the `anthropic-beta` header.

Whichever client you choose, send the files beta only to your own server, since the hosted service refuses it.